**Removing `/etc/claude-desktop-ssh.old` when it is a folder**

`/etc/claude-desktop-ssh.old`, the old settings folder left on a Claude Desktop SSH host after a swap, is removed in three stages as root when it isn't a link. First, close it to other accounts:

```bash
[ ! -L /etc/claude-desktop-ssh.old ] && chown root:root /etc/claude-desktop-ssh.old && chmod 0700 /etc/claude-desktop-ssh.old
```

Second, unmount whatever this lists, because removing the folder would otherwise empty those mounts:

```bash
grep ' /etc/claude-desktop-ssh\.old' /proc/self/mountinfo
```

Third, delete it, but only once you no longer need it and after the host's next restart:

```bash
rm -rf -- /etc/claude-desktop-ssh.old
```